**Q: Got a working curl for setting a Claude Tag Bundle's repos?**

This Claude API request to the beta Update Bundle Repositories endpoint grants read-only access to `acme/docs` and write access to `acme/api` and `acme-labs/*`:

```bash
curl https://api.anthropic.com/v1/organizations/claude_tag/bundles/$BUNDLE_ID/repositories \
    -H 'Content-Type: application/json' \
    -H 'anthropic-version: 2026-10-21' \
    -H 'anthropic-beta: experimental-claude-tag-2026-10-21' \
    -H "Authorization: Bearer $ANTHROPIC_API_KEY" \
    -d '{
          "read_only_repositories": [
            "acme/docs"
          ],
          "repositories": [
            "acme/api",
            "acme-labs/*"
          ]
        }'
```

Set `BUNDLE_ID` to your Bundle's identifier, which starts with `capp_`, and `ANTHROPIC_API_KEY` to your key. Since the body includes both lists, both are replaced in full, so swap in your complete sets of repositories before running it.